To take on the host's CSS tokens, an MCP app widget bound for the Claude connector directory uses `applyHostStyleVariables`. It also needs a meta tag naming the light and dark color schemes and a rule that makes `html` and `body` transparent:

```html
<meta name="color-scheme" content="light dark">
```

```css
html, body { background: transparent }
```

Together these form the theming requirement in `directory-checklist.md`, the submission checklist of the `mcp-server-dev` plugin's `build-mcp-app` skill.